# Worked example: one Claude Code plugin, from personal use to a team catalog

Dana wrote a Claude Code plugin called `my-first-plugin`. It has a single skill, `hello`. Because Claude Code prefixes each plugin skill with the name of its plugin, she runs it in a session by entering `/my-first-plugin:hello`.

**Stage 1: personal use.** While Dana is the only user, she loads the plugin with `--plugin-dir`. Saving it in her skills directory would also work.

**Stage 2: two colleagues ask for it.** She sends them a `.zip` of the plugin; handing over the directory is the other option. Sharing one plugin with a few people calls for nothing more.

**Stage 3: the team adopts it.** Now a defined group should install her plugins and keep getting her updates from a catalog she controls. That is the situation a marketplace of her own is meant for. Had the goal been to offer the plugin to everyone, she would have submitted it to Anthropic's directory instead.

A marketplace is a directory holding `.claude-plugin/marketplace.json` plus the plugins it lists. From her shell, Dana makes the two folders and copies the plugin under `plugins/`:

```bash
mkdir -p my-marketplace/.claude-plugin my-marketplace/plugins
cp -r my-first-plugin my-marketplace/plugins/
```

Next she works out the `source` value for the plugin's entry in `marketplace.json`. The path is measured from the marketplace root, which is whichever directory contains `.claude-plugin/`. Here that is `my-marketplace/`. The plugin is at `my-marketplace/plugins/my-first-plugin`, so dropping the root gives this entry for the `plugins` array:

```json
{
  "name": "my-first-plugin",
  "source": "./plugins/my-first-plugin",
  "description": "A greeting plugin to learn the basics"
}
```